Staying within the Opus 4 series while getting its most capable member means choosing a highly autonomous model with clearer, warmer writing and strength in memory, knowledge work and long-horizon agentic tasks. Long prompts carry no premium on it, since the whole 1M context window uses standard Claude API pricing. This is Claude Opus 4.8. Coming from Claude Opus 4.7, nothing new breaks because the API surface is identical: set the ID to `claude-opus-4-8` and re-tune the prompts.